**Q: I'm new to the Zoom plugin for Claude. Does it have anything on known inconsistencies for people embedding Zoom meetings in an Electron app?**

Yes. The Zoom plugin, which lives at `partner-built/zoom-plugin` in the anthropics/knowledge-work-plugins GitHub repository, has a Meeting SDK skill for Electron with a troubleshooting page titled "Deprecated and Contradictions". The page collects four issues observed from crawled Zoom docs and the provided SDK package context:

1. Electron version guidance that contradicts itself.
2. Modules flagged as deprecated in the API reference.
3. Caveats about feature availability.
4. A caveat about the Python build toolchain.

Each issue is paired with a recommended action. The file's path inside the plugin is `skills/meeting-sdk/electron/troubleshooting/deprecated-and-contradictions.md`.